**Q: When is the Zoom plugin's SDK upgrade process actually worth pulling out?**

The SDK Upgrade Workflow, a reference in the partner-built Zoom plugin of Anthropic's knowledge-work-plugins GitHub repository, lists three situations that call for it. The first is a customer whose Zoom SDK integration is multiple versions behind. The second is the possibility that breaking changes exist between the version in use and the latest version. The third is the need for a defensible, version-by-version upgrade plan.

A team running an old Meeting SDK Android build several releases behind the latest fits the first case directly. If that team also has to justify each step of the move, the third case applies as well.